How can an agent in Claude Managed Agents begin working without a person or program opening each session? Give it a recurring cron schedule, and it starts sessions autonomously whenever the schedule fires, finishing its tasks at predictable intervals. That arrangement is called a scheduled deployment, and it is currently in beta. Developers set one up, manage it and look through its past runs with the Deployments API, which belongs to the Claude API.